# Code review: a Python request builder for Claude Fable 5.2

Claude Fable 5.2 has preserved thinking: the Claude API checks each replayed `thinking` block against the messages that preceded it, and an edit invalidates the reasoning after it. This harness does not use the `mid-conversation-system-clear-at-2026-08-21` beta. All helper functions are the application's own.

```python
def next_request(messages, tool_results, state):
    remove_old_reminders(messages)          # (1)
    shorten_old_tool_results(messages)      # (2)
    strip_assistant_text(messages)          # (3)
    blocks = tool_results + [reminder_text_block(state)]
    messages.append({"role": "user", "content": blocks})
    return messages
```

**The append is correct.** Without the beta, a per-turn reminder goes in as a `text` block after the `tool_result` blocks, inside the same user message.

**(1) Remove.** Earlier reminders must remain. Claude Fable 5.2 acts on the newest copy, so deletion is unnecessary. Deleting, rewording or rebuilding a sent reminder from current state is an edit. Adopting the beta would not change this: a `clear_at` system message that has cleared renders nothing and costs no input tokens, yet it must stay byte for byte because thinking is still checked against it.

**(2) Move to ingestion.** Truncate tool output before the first request that carries it, then leave it alone. Later trimming belongs to server-side context editing or server-side compaction, neither of which counts as an edit.

**(3) Remove.** Assistant content goes back exactly as received: text blocks untrimmed and `tool_use.input` as the API produced it. A normalized copy of the input is fine for running the tool, provided the original is echoed.

```python
def next_request(messages, new_results, state):
    blocks = truncate_new(new_results) + [reminder_text_block(state)]
    messages.append({"role": "user", "content": blocks})
    return messages
```